`top_k` belongs with `temperature` and `top_p` on the list of parameters that a Claude Haiku 5.5 request should not carry. The instruction for `claude-haiku-5-5` covers all three: omit them. Dropping one or two and keeping the rest does not meet it. A request parameter that Claude Haiku 5.5 does support is `effort`, which steers the depth of the model's adaptive thinking and defaults to `medium` on the Claude API.